**Q: I've sat through enough bloated prep docs. The Common Room weekly brief is supposed to be one short document in date order, correct?**

Correct. The weekly-brief command in the partner-built Common Room plugin, part of Anthropic's knowledge-work-plugins repository, tells Claude to compile a single weekly briefing with two parts: a week overview, and per-meeting sections sorted by date. Length is addressed directly in the closing instruction of `commands/weekly-brief.md`:

```
Keep each per-meeting section tight and scannable. Total briefing should be readable in under 10 minutes.
```

The target of under 10 minutes applies to the whole briefing, overview and meeting sections together. The meetings covered are external ones, meaning calls with customers, prospects or partners.